**`count_response.input_tokens * 0.000004`: what it covers**

`count_response.input_tokens * 0.000004` estimates, in dollars, the input cost of a planned request to `claude-opus-5-6`, whose input price is $4 per 1M tokens. The token count comes from `count_tokens` in the Anthropic Python SDK. The multiplier is tied to that model's price and must change for a model priced differently. Output tokens are not part of the result.

```python
count_response = client.messages.count_tokens(
    model="claude-opus-5-6",
    messages=messages,
    system=system
)
estimated_input_cost = count_response.input_tokens * 0.000004
print(f"Estimated input cost: ${estimated_input_cost:.4f}")
```